**Self-test: service tiers on the Claude API**

Service tiers are a legacy Claude API feature. Standard is the default, best-effort tier. Priority Tier gives requests precedence over all others and requires an existing capacity commitment.

**1. A colleague remembers signing a 9-month commitment. Is that one of the terms?**

No. Existing commitments come in four lengths: 1 month, 3 months, 6 months, and 12 months. No new commitment of any length is for sale, although holders can use theirs through the contract end date.

**2. True or false: every Claude model supports service tiers.**

False. Support is limited to select models. For the Messages API on the Claude API there are seven: Claude Haiku 4.5, Claude Sonnet 4.6, Claude Opus 4.5, Claude Opus 4.6, Claude Opus 4.7, Claude Opus 4.8, and Claude Fable 5.

**3. An organization with a running commitment builds on Managed Agents. How does it turn on Priority Tier there?**

It cannot. Managed Agents does not offer service tiers, whether or not the organization holds a commitment. The Messages API is where they are supported.

**4. What uptime figure goes with Priority Tier, and what kind of figure is it?**

The figure is 99.5 percent, and it is a target that Priority Tier pursues through prioritized computational resources. It applies to requests inside the committed capacity, because requests beyond that capacity are served at standard tier.

**5. Where does a team go if it needs guaranteed capacity now?**

It contacts sales at https://claude.com/contact-sales.